Rewriting a Ruby `thinking` parameter for the Claude Messages API from a plain hash into the typed Ruby class calls for one rename. The hash below picks empty thinking blocks through its `display:` key.

```ruby
{type: "adaptive", display: "omitted"}
```

Once the typed class is used, that field gains a trailing underscore and becomes `display_`. Going the other way, from the class back to a hash, the underscore is dropped. Both spellings refer to the field controlling which text thinking blocks hold.